Who owns the agent? That question settles how to update it in the Claude Managed Agents beta. If a declarative loop owns it, as a CI job does when it applies agent definitions from checked-in files, the update can go through unconditionally. The later of two concurrent writes to one field or `metadata` key then wins silently, and a burst of simultaneous writes can produce a 429 error. Interactive callers should instead make updates conditional by default, which means supplying the `version` they last read.